**Adding Team.ReadBasic.All to a tenant that consented earlier**

Listing the teams a user belongs to requires Team.ReadBasic.All, which a tenant lacks if it approved Claude's Microsoft 365 connector before the permission was added. Reconnecting in Claude won't add it, because an approved tenant gets no new consent screen. The route that works is manual admin consent in Microsoft Entra ID, repeated by a Global Administrator. That step grants every current permission, so any write permissions removed on purpose need revoking again. Until consent is repeated, Teams tools relying on the permission return a 403 "Missing scope" error.